A drone photography studio schedules shoots with a C# assistant. The developer wants her own code to execute the weather check whenever Claude asks for it and to assemble the answer that goes back.

The Claude C# SDK's beta tool runner permits this inside its loop. A tool use block is the part of Claude's message that requests a tool call, and `TryPickToolUse` finds it. When `StopReason` isn't `"tool_use"` or no such block exists, `continue` leaves state untouched so the loop exits normally. Otherwise the code runs the tool and wraps the output in a result block tied to the call's ID:

```csharp
await foreach (var message in runner)
{
    var toolUseBlock = message
        .Content.Select(block => block.TryPickToolUse(out var toolUse) ? toolUse : null)
        .FirstOrDefault(toolUse => toolUse is not null);

    if (message.StopReason != "tool_use" || toolUseBlock is null)
    {
        continue;
    }

    var toolResult = new BetaToolResultBlockParam(toolUseBlock.ID)
    {
        Content = await getWeatherTool.ExecuteAsync(toolUseBlock, default),
    };
    // Push the assistant message and toolResult next.
}
```

She then passes the assistant message and `toolResult` to `runner.PushMessages()`, which makes the runner skip its own append.